Every night at three, a build engineer's script asks Claude to tidy a repository, and nobody is awake to answer "may I run this?" questions. Priya, the engineer, has two jobs in mind. For the first, anything that needs a question should simply be refused. For the second, she wants shell commands and network requests reviewed by something other than a person.

Two permission modes in the Python Agent SDK match these jobs. A permission mode is the `PermissionMode` value that controls tool execution. `"dontAsk"` denies calls that would otherwise prompt, so it fits the first job. In `"auto"`, a model classifier reviews actions such as shell commands and network requests, which fits the second.

```python
from claude_agent_sdk import ClaudeAgentOptions

refuse_prompts = ClaudeAgentOptions(permission_mode="dontAsk")
classifier_review = ClaudeAgentOptions(permission_mode="auto")
```